# Reading and Managing Meetings with Zoom's Classic OAuth Scopes

An OAuth scope is a named permission held by an app. The Zoom plugin for Claude, kept at `partner-built/zoom-plugin` in the `anthropics/knowledge-work-plugins` repository, includes a reference of Zoom's classic scopes drawn from Zoom's developer docs. Four of those scopes handle most ordinary meeting work, and they fall into two pairs.

The read pair is `meeting:read`, described as "View your meetings", and `meeting:read:admin`, described as "View all user meetings". Their descriptions differ in whose meetings are visible, but their lists of associated APIs are the same. Either one is tied to Get a meeting, List meetings, List upcoming meetings and List meeting templates. Both also cover Get meeting invitation, Get meeting's token, Get livestream details and Get a meeting survey, along with the calls that read registrants, registration questions and polls.

The write pair is built the same way. `meeting:write` carries the description "View and manage your meetings", and `meeting:write:admin` carries "View and manage all user meetings". Again the two share one API list, which includes Create a meeting, Update a meeting, Delete a meeting, Update meeting status, Create a meeting's invite links and Create a meeting template from an existing meeting.

Registrants, polls and surveys appear on both sides of the divide. Looking at them belongs to the read pair, while changing them belongs to the write pair. Under `meeting:write` or `meeting:write:admin`, an app can add or delete a registrant, update a registrant's status, perform batch registration and update registration questions. Polls can be created, updated, deleted or created in a batch. For meeting surveys, the write scopes list update and delete operations.